Participants who want to discuss technical questions about delivering agent skills through the Model Context Protocol, evaluate patterns or review proposals have a one-hour slot every Tuesday. Any participant may attend this 60-minute weekly meeting, which is not limited to the group's leads. It is the Working Session of the Skills Over MCP Working Group, which maintains the official MCP Skills extension.